**Academy Enrollments in the Claude API**

An Academy Enrollment is a record of one member's progress in one Claude Academy course. The List Academy Enrollments endpoint, in the beta organization part of the Claude API, returns these records for an organization's members:

```
GET /v1/organizations/academy/enrollments
```

Only Claude Enterprise organizations can use the endpoint. Claude Platform (Claude Console) organizations cannot, and neither can organizations that have HIPAA readiness enabled. The caller authenticates with an Admin API key, and that key needs the `read:academy` scope.

Two conditions decide which records appear. The enrollment must belong to a current member, and it must count toward the organization. Usually, an enrollment counts toward whichever organization the member was signed in to at the moment of enrolling.

A response has two top-level fields: `data`, an array of `BetaAcademyEnrollment` objects, and `next_page`, a token for fetching more results. Each object in the array carries nine fields: `type` (the value `"academy_enrollment"`), `id`, `actor`, `badge_issued_at`, `course_id`, `course_title`, `created_at`, `status` and `updated_at`.

The `actor` field answers the question of whose enrollment it is. It holds a `BetaAcademyEnrollmentUserActor` object that identifies the member. Because other kinds of actor can be added, a client reads the actor's `type` first and only then looks at its remaining fields.

Two of the RFC 3339 timestamps mark milestones in the member's history with the course. The start is `created_at`, the time when the member first enrolled. The other is `badge_issued_at`, the time when the member's badge for the course was issued. It stays null for as long as the member has no badge, so a client has to handle both a string and a null there.